**Q: I've already built a couple of tools for Claude on Amazon Bedrock. Does a tool that calls other tools need some special mechanism?**

You already know the mechanism. A batch tool, which invokes multiple other tools simultaneously, is implemented just like any other tool for Claude. It needs two pieces:

1. A tool specification, with a name, a description and an input schema, so Claude knows how to call it.
2. A function that handles the call when Claude uses it.

In the Python example from the Claude Academy course "Claude with Amazon Bedrock", the specification is named `batch_tool` and accepts an `invocations` array. The handler is `run_batch`, which loops over the invocations and runs each one through your existing `run_tool` function. You also add a `batch_tool` case to `run_tool` so the call reaches the handler.